**Cap how many steps the agent takes?**

*Python Agent SDK. I want a ceiling on the agent loop, counted in turns rather than dollars.*

Use `max_turns` in `ClaudeAgentOptions`, the configuration dataclass for Claude Code queries. It sets the maximum number of agentic turns. The type is `int | None`, and the default is `None`, so pass an integer to set a ceiling of your own.

```python
import asyncio
from claude_agent_sdk import query, ClaudeAgentOptions


async def main():
    options = ClaudeAgentOptions(max_turns=10)
    async for message in query(prompt="Fix the failing test", options=options):
        print(message)


asyncio.run(main())
```

The dollar-based limit is a different field, `max_budget_usd`, which stops the query based on a client-side cost estimate.